`weekly-ai-visibility-report` is a skill in Atlan's AEO Skills plugin on the Claude marketplace. It produces a weekly report covering AI citations and brand mentions, the competitors that were cited instead, and whether past fixes worked. The skill is meant for requests such as a weekly AEO (answer engine optimization) report, AI share of voice, or sharing a report.